A portfolio manager opens a quarterly note, reads three paragraphs about "strong performance", and still cannot tell whether the company did better or worse than expected. The earnings-analysis skill's best-practices guide, from the earnings-reviewer plugin in Anthropic's anthropics/financial-services repository, treats that note as flawed.

It says an earnings update should lead with the conclusion: whether results beat or missed expectations, and whether estimates go up or down. Variances should be quantified, for example "beat by $120M or 3%". In the guide's words, "Strong" means nothing, while "$150M beat on $1.2B revenue" is clear. Vague language without quantification is on its list of common mistakes.

A number alone is not enough either. The report should explain why results differed from expectations, so a writer who reports a revenue beat also identifies the drivers behind it.